A text-adventure game keeps long sessions with Claude as narrator, and each turn resends earlier responses, thinking blocks included. A teammate says there is a request setting related to those carried-over blocks, and the developer wants to know where it goes and what it requires.

The setting is `block_binding`, part of preserved thinking in the Claude Messages API. It sits inside the `thinking` object, next to `type`, and two types accept it: `"adaptive"` (Claude decides whether and how much to think) and `"enabled"` (deprecated extended thinking with a token budget). The `"disabled"` and `"between_tools"` types take no extra fields, so `block_binding` has no place with them.

`block_binding` is a beta field. Requests that use it need the `thinking-binding-controls-2026-08-01` beta. Its values are listed under the topic "Prefix checks on thinking blocks".